**When a request hits my Managed Agents webhook endpoint, how can my Java code tell it's authentic, and what do I catch if it isn't?**

Pass the request to `client.beta().webhooks().unwrap(...)` in the Anthropic Java SDK. This beta method does the verification for Claude Managed Agents webhooks: it checks the signature, checks the timestamp, and parses the event for you. If it can't, it throws `AnthropicWebhookException`, which is the exception to handle.

```java
var webhookEvent = client.beta().webhooks().unwrap(UnwrapWebhookParams.builder()
    .body(rawBody)
    .headers(Headers.builder().putAll(requestHeaders).build())
    .build());
```

`rawBody` has to be the request body as it arrived, not a re-serialized copy, and `requestHeaders` is a `Map<String, List<String>>`. A client built with `fromEnv()` takes the secret from `ANTHROPIC_WEBHOOK_SIGNING_KEY`.